**Document & asset creation skills**

Document & asset creation is the first skill category in Anthropic's "The Complete Guide to Building Skills for Claude." Skills of this kind create consistent, high-quality output, including documents, presentations, apps, designs and code. Their key techniques are embedded style guides and brand standards, template structures, and quality checklists run before finalizing. No external tools are required, since they use Claude's built-in capabilities. The real example given is the frontend-design skill, and the guide also points to skills for docx, pptx, xlsx and ppt.